The `params` TypedDict that describes one request inside `messages.batches.create()` has no `temperature`, `top_p` or `top_k` field in `anthropic` Python SDK 1.x. Only the type definition changed: a type checker flags such a key, yet the SDK still forwards it when the program runs. A Claude batch request that depends on the setting may keep the key, provided the code sends API version `2023-06-01` and the pinned model accepts it, as Claude Sonnet 4.6 does.

```python
params = {
    "model": "claude-sonnet-4-6",
    "max_tokens": 256,
    "messages": [{"role": "user", "content": "Name three rivers."}],
    "temperature": 0.2,
}
```